**Q: At what point does Anthropic's Terraform provider log in? I'm asking because I'd like a brand-new workspace and its agents to come out of the same run.**

It authenticates before it plans, and that timing rules out your single run. On the Claude API, the credential determines the workspace: Managed Agents resources under the default provider block (the one with no alias) go in whichever workspace that block's credential acts in. That workspace therefore has to exist before you plan.

A workspace declared as `anthropic_workspace` doesn't exist until the apply creates it, which is after authentication. One `terraform apply` can't both create the workspace and manage Managed Agents resources in it. Create the workspace in one configuration, then manage the agents from a second configuration that runs with a credential for that workspace.